**Send file content** and **Largest file size (MB)** are Inference hooks settings (Claude Enterprise; file checks are in beta) that affect circuit breaker trips. With **Send file content** on, an AI security server that refuses large request bodies with HTTP `413` is logging failures, and repeated large uploads can trip the breaker. After that, prompts and files either fail or go uninspected, as set by **Failure handling**. The preferred fix is a server that accepts the full request size. Where that is impossible, reduce **Largest file size (MB)** until file frames fit within the server's limit.